A podcast-editing app's job runner catches every exception and requeues the task. A reviewer notices that this also covers the task that renews each customer's Claude tokens, and a teammate proposes clearing the blocking flag so that retries go through.

Both ideas conflict with how Linked billing (Claude Platform OAuth beta) treats refresh tokens: one that was already replaced ends the customer's link if it arrives after 30 seconds. Anthropic's Python refresh sample signals "do not send again" with a dedicated exception:

```python
class RefreshOnHoldError(Exception):
    """The refresh token must not be sent again. Don't catch this to try again.

    If new_tokens is set, only the write failed: store those tokens.
    """

    new_tokens: ConnectionTokens | None = None
```

`ConnectionTokens` is the stored token record. Exclude this exception from the runner's retry logic. The sample's `refresh_connection()` also raises it on every later call for that customer, and the record's `hold_reason` shows why the hold was set.